**Multiagent orchestration, memory stores and sandboxes on Google Cloud**

Multiagent orchestration is a beta feature of Claude Managed Agents on Claude Models on Google Cloud (Anthropic managed), the Anthropic-run Claude API reached through a Google Cloud project. Dynamic workflows and session threads sit under it, also in beta. Memory stores are in beta too, as are both sandbox types, cloud and self-hosted. Self-hosted sandboxes have a caveat attached: the offering's "Features not supported" list has entries on memory stores and workers that anyone planning to self-host should read.